Working through the exercises, a graduate student searches for the stub where he must write the code that runs several company analyses in parallel, and he can't find one. In Anthropic's Research Desk workshop app for Claude Managed Agents (anthropics/cwc-workshops), there is none to find. Most of the interesting parts are left as numbered `TODO(workshop-N)` stubs, but the bounded fan-out in `analyzeMany` ships already implemented. The reason is timing: it is plumbing that the Scorecards tab needs from Act 3, "One company, done properly", onward. The workshop suggests reading the function on reaching Act 5, "Talk to the head of research", the act in which the app's server answers the head's dispatch tool call.